**Seeing which documents were added to Claude projects**

To list documents that entered Claude projects, filter the Compliance API activity feed for uploads. Each resulting record always has the document's ID in `claude_project_document_id` and the destination project's ID in `claude_project_id`. Three extras may be present: the name in `filename`, the originating file's Microsoft Purview labels in `purview_sensitivity_labels`, and, if no Inference hooks verdict was obtained, a reason in `inference_hooks_not_checked_reason`. The object is `ClaudeProjectDocumentUploaded`, and its type value is `claude_project_document_uploaded`.

```
GET /v1/compliance/activities?activity_types[]=claude_project_document_uploaded
```